**`traces` and `delivery_health.traces` on a telemetry destination**

`traces` and `delivery_health.traces` are nested objects on each destination in the example response of List Telemetry Destinations, the beta Claude API endpoint `GET /v1/organizations/telemetry_destinations`. The `traces` object holds `content_mode`, `enabled`, `endpoint_url` and `max_content_bytes`. The `delivery_health.traces` object holds `last_error`, `last_error_at` and `last_success_at`.

```json
{
  "delivery_health": {
    "traces": {
      "last_error": "last_error",
      "last_error_at": "2019-12-27T18:11:19.117Z",
      "last_success_at": "2019-12-27T18:11:19.117Z"
    }
  },
  "traces": {
    "content_mode": "metadata_only",
    "enabled": true,
    "endpoint_url": "endpoint_url",
    "max_content_bytes": 0
  }
}
```